Zero Data Retention and HIPAA are treated differently when it comes to exceptions for Anthropic's managed agents. Zero Data Retention has one, for the self-hosted service under Legacy ZDR. HIPAA ineligibility is stated across the board, covering every sub-feature, and Business Associate Agreement (BAA) coverage is not currently offered. The product with this across-the-board HIPAA ineligibility is Claude Managed Agents, which is in beta.